# Design note: modeling connector block status in an admin tool

This note covers an internal tool that shows whether a Claude Enterprise organization blocks a given directory connector. It uses Get Connector Request Block from the Claude API's Connectors API, a beta that Claude Platform (Claude Console) organizations and organizations with HIPAA readiness enabled cannot use.

**Meaning of a record.** A `BetaConnectorRequestBlock`, or Connector Request Block, prevents the organization's members from asking for a single directory connector. The tool labels such a connector "requests blocked".

**Primary key.** The tool keys its records on `directory_connector.id`, the ID of the connector's directory listing. No separate block ID column is needed, since the block has no ID and the API addresses it by the connector's.

**Detecting status.** A blocked connector produces a 200 with the block. An unblocked connector produces a `404`, so the tool cannot treat every 404 as a failure. Omitting the header `anthropic-beta: ce-connectors-2026-09-16` also yields a `404`, so the tool sets that header on all calls before reading a 404 as "not blocked".

**Fields to display.** The example 200 body supplies these:

| Field | Content |
|---|---|
| `created_at` | A timestamp, such as `2019-12-27T18:11:19.117Z` |
| `type` | `"connector_request_block"` |
| `directory_connector.type` | `"directory_connector"` |
| `directory_connector.id` | The connector's listing ID |

The `directory_connector` object also includes `name`, `description`, `url` and `directory_url`, which the tool shows beside the status.